`name`, `access_type`, `external_user_details` and `metadata` don't all behave alike in a Claude Platform user profile update sent to `POST /v1/user_profiles/{id}`. A new `name` or `access_type` replaces what was stored, and so does each field you send inside `external_user_details`. `metadata` is merged one key at a time: a key in the request overwrites its stored value, a key set to an empty string is deleted, and a key you omit is left unchanged.